**The Sentry `eventids` endpoint**

`GET /api/0/organizations/{org}/eventids/{event_id}/` is the Sentry REST API call that resolves an event ID to the project and the issue it belongs to. The path needs only the organization slug and the event's 32-hex-character ID; no project slug appears in it. The API reference of the sentry-api skill, part of Anthropic's claude-tag-plugins repository, lists it among the event endpoints.

```
GET /api/0/organizations/{org}/eventids/{event_id}/
Authorization: Bearer ${SENTRY_TOKEN}
```